**Q: Two tool calls in a turn: a quick lookup and a report generator that takes ages. Any way to answer Claude now and deliver the report later?**

Async tools cover this. They are an optional Claude API feature for slow custom tools. In the next user message, the `tool_result` block for the slow call can have `status: "running"`, and you send the tool's output in later messages.

The ordinary formatting rule still holds. That next user message contains one `tool_result` for each `tool_use` block Claude produced, matched through `tool_use_id`. The lookup's block carries its finished content, and the report's block carries the running status. What async tools change is when the slow tool's real output arrives; the call is still answered in the message that directly follows Claude's turn.